Friday evening orders are coming in, and the menu-description writer for a food-truck marketplace is returning `400` errors because the Claude API rejects the name of an experimental feature it requests. Hana Kobayashi has to decide what to do in the next few minutes.

The error message offers two routes: "Please consult our documentation at platform.claude.com/docs or try again without the header." The header in question is `anthropic-beta`, which enables experimental features called betas.

If the descriptions can be written without the experimental feature, Hana can resend the `/v1/messages` request with the `anthropic-beta` header removed. If the feature is needed, she looks up its exact beta name at platform.claude.com/docs, remembering that a correct name also fails when her organization lacks access.

Dropping the header doesn't suit endpoint-scoped beta APIs. For example, `/v1/agents`, `/v1/sessions` and `/v1/environments` require `managed-agents-2026-04-01` on every request.